Seeing no diagnosis header on a Claude API response does not prove that replayed thinking blocks survived. Streaming can cause it to be missed, and traffic through a partner cloud's proxy may arrive without it. Even when it comes through, it can be sparse: blocks created outside your organization get only the bare fact, with no kind, pattern or changed path. These limits apply to `anthropic-thinking-prefix-mismatch`, an unpublished header, so detect breaks by diffing consecutive requests and treat it as a second check.